**Q: I've got two accounting systems connected to Anthropic's Small Business plugin, plus Shopify and Stripe. What keeps my revenue from being counted twice?**

The plugin's connector map sets two rules. First, with two ledgers (accounting connectors such as Xero or QuickBooks) connected, skills read both, one is named the source of record for totals, and the two are never summed. Second, when a storefront (Shopify or Square) and a payments connector (PayPal, Square or Stripe) are both connected, an order and its settlement count as one sale. Revenue comes from whichever of them you, the owner, name as the source of record, and the other supplies timing, fees or stock.